**Q: Can a platform built on the Claude API offer Enterprise Frontier Safeguards to its own customers?**

Yes. An organization that accepts the Enterprise Frontier Safeguards (EFS) terms can offer EFS to its end customers, the customers who use Claude through the organization's product or platform. The offer goes together with accepting those terms, so include acceptance in your plan.

Offering EFS is one of the paths associated with user profiles on the Claude API. A user profile represents one end customer and carries an opaque ID that you send with each request for that customer, which lets Anthropic tell their traffic apart from the rest of your organization's.